An email from Anthropic containing published findings or research insights can follow from having given a research interview. Anthropic may use email to pass along results of the interviews that the recipient participated in. The practice belongs to the terms for the survey tool called Anthropic Interviewer, and those terms cover sessions that were completed on or after March 23, 2026.